Running the Claude Cookbook's Pydantic tool use example (April 12, 2024) prints "Note saved successfully!", yet no note is written anywhere. The tool is client-side, so Claude supplies the arguments and the developer's Python code does the work, and that code is only a placeholder:

```python
def save_note(note: str, author: dict, priority: int = 3, is_public: bool = False) -> None:
    print("Note saved successfully!")
```

Real storage requires replacing the `print` call with an implementation inside `save_note`, which receives the note text, an author dictionary, a priority defaulting to 3 and an `is_public` flag defaulting to False.